**How to monitor scheduled runs in self-hosted Claude Managed Agents**

A scheduled deployment starts a new agent session at set times. Monitoring it means answering two separate questions: whether the session started, and whether the agent finished.

**Set up the alert for missed starts**

1. Send your server's metrics to Prometheus.
2. Take `monitoring/prometheus-alerts.yaml` from your release's archive and load the `CMAScheduledRunsMissed` rule.
3. When the alert fires, a scheduled run started no session. Look for `deployment_id` in the server's log to learn which scheduled deployment it was.

**Find the reason**

Using the server API key, list the runs that have errors, and let each error guide the fix. One cause is a dependency that has been archived or gone missing, such as a vault. In that case the server refuses the run and also pauses the schedule. After you repair the dependency, the creator of the scheduled deployment has to unpause it. Updating, unpausing, and manual runs are reserved for the creator, whereas an administrator can read, pause, or archive anyone's scheduled deployment.

An outage is another cause. If every server was down, only the most recent missed run starts afterward, and only when it's less than an hour late. Search the log for this text to find skipped runs:

```
skipped a deployment's scheduled runs
```

**Confirm the outcome**

The server records a run as a success the moment its session starts. A model call that fails afterward doesn't change that result. Read the session history to see whether the agent completed the work.